"Next step / approvals needed" closes the report produced by `/claude-api cost-optimize` for a Claude API project. It holds a measurement budget ask, an eval prerequisite, or "no changes recommended". The report skeleton places it last, after the assumptions, token profile, ranked shortlist, proposed changes and levers skipped. That order is required, as are the shortlist table's columns, and everything else in the report is flexible.